**Q: Vaisala Xweather plugin: how many tools, and is there a naming pattern?**

There are 21 tools in the Claude marketplace listing for Vaisala Xweather, and all of them start with the prefix `xweather_get_`. The rest of each name identifies the kind of weather data involved. A few examples show the pattern:

```
xweather_get_current_weather
xweather_get_forecast_airquality
xweather_get_historical_lightning_strikes
xweather_get_roadweather_routes
xweather_get_raster_maps
```

Many names add a time word after the prefix, such as `current`, `forecast` or `historical`, while others, like `xweather_get_tropical_cyclone_detail` and `xweather_get_weather_conditions`, go straight to the subject. No tool in the list of 21 departs from the `xweather_get_` opening.